**If the CLI is the recommended way to define Managed Agents, is it wrong to call `agents->create` from PHP at all?**

It's a supported route with a specific purpose. Creating agents and environments in code, through `$client->beta->agents->create` and `$client->beta->environments->create`, is meant for situations where provisioning must be programmatic. Otherwise Anthropic recommends version-controlled definition files synced with `ant apply`.

Placement is what matters once you reach production. Put the create call in setup code, such as a provisioning script, and record the ID it returns. The code that serves each request should only open sessions against that stored ID, because agents are persistent and are meant to be created once.